The Taplio plugin for Claude keeps media handling inside the chat. When a LinkedIn draft needs media, Claude opens a panel, and that panel shows either the media library the user has already built or a drop zone for a new file. The media then lands straight on the draft. Taplio's listing introduces this behavior with the sentence "Media stays in the chat."